Two PostgreSQL connections of a self-hosted Claude Managed Agents server can't pass through a connection pooler in transaction mode: the single connection that listens for notifications, and the one that the `migrate` command uses. They have their own settings, `store.listen_database_url` and `store.migrate_database_url`. Upkeep connections such as the heartbeat also get a separate string, `store.control_database_url`. Left unset, all three take the value of `store.database_url`. They apply only when `store.backend` is `postgres`.